**Moving around `/diff` output by keyboard in Claude Code**

Suppose you want to read one changed file in Claude Code's classic renderer. After running `/diff`, highlight the file with Up or Down and press Enter, then scroll its diff with the same arrows or with PageUp and PageDown. One press of Esc returns to the file list, and pressing it again there closes everything. Switching between the working tree (`Current`) and a single turn's edits takes Tab to reach the `source` picker, the arrows to choose, and Enter to apply. These are the controls of the diff dialog.